**Keeping approvals for small, reviewed follow-up commits in Claude Approvals**

Suppose a team wants an approval to survive a follow-up push only when the change is minor and Claude has passed the new commit. In Claude Approvals, minor means a `claude/diff` rating of `trivial` or `same_intent`, and the pass comes from `claude/code_review`. Both go into a `seats` condition under the rule's `reuse` key in `.claude/approvals.yml`:

```yaml
    reuse:
      seats: "claude/diff <= same_intent AND claude/code_review = pass"
```

The condition doesn't rescue every approval. A rebase, amend, or squash that is force-pushed, changes the diff, and replaces the approved commit makes the approval stop counting. So does a dismissal by GitHub at a push.